The cost limit per task is the third decision rule of a measured latency search, which compares many speed changes to a Claude workload on an eval. The limit applies to whole configurations, each being a combination of model, effort and thinking. A cost per task that lies within the noise of the limit counts as within the limit. The condition "no more than today's cost", used to choose one of the search's two results, is read in the same way.